**I assumed I had to put my key in `x-api-key` to fetch a role from the Claude API's compliance endpoints. A colleague's script doesn't have that header at all. Is it broken?**

A missing `x-api-key` header doesn't make it broken. On the Get Compliance Role endpoint, which returns one role of an organization, `x-api-key` is optional. Anthropic's example request omits it and authenticates with a compliance API key sent as a bearer token in the `Authorization` header:

```bash
curl https://api.anthropic.com/v1/compliance/organizations/$ORG_UUID/roles/$ROLE_ID \
    -H 'anthropic-version: 2026-10-21' \
    -H "Authorization: Bearer $ANTHROPIC_COMPLIANCE_API_KEY"
```

Here the environment variable `ANTHROPIC_COMPLIANCE_API_KEY` holds the compliance API key. If your colleague's script sends `Authorization: Bearer` followed by that key, it matches this pattern.